Since nothing can undo the database migration that an upgrade performs, going back to an earlier release of self-hosted Claude Managed Agents hinges on compatibility. If the release that you ran before will accept the migrated database, no records are lost, and the method is called a redeploy. If it turns the database down, you need the backup instead, and any data written after that backup began is gone. That second method is called a restore.